Fallback credit has no role in retries of refused Claude Message Batch requests. When a safety classifier declines a request in a batch (the result is `succeeded` with the stop reason `refusal`), no credit token comes back with it. The consequence is a cost: if the request involves a cache, the retry on another model pays to write that cache a second time. Message Batches are the Claude feature for running many Messages API requests asynchronously.